The beta `message-threads-2026-08-12` enables message threads, short-lived server-side conversations on the Claude Messages API, and it doesn't require the SDK's thread helper. Pass it in `betas` on an SDK's ordinary `create`, or in the `anthropic-beta` header with cURL, and send `thread` on every request. In Python:

```python
import anthropic

client = anthropic.Anthropic()
reply = client.beta.messages.create(
    model="claude-opus-5-6", max_tokens=16000,
    messages=[{"role": "user", "content": "Hi! I have a question about an order."}],
    thread={"type": "create"},
    betas=["message-threads-2026-08-12"],
)
```

Your application then owns two jobs: storing the conversation, and replaying it (resending it in full) when the thread can't be continued.